**Q: Here's what worries me about letting Claude run as an agent. Users leave things out all the time. What happens when the request is missing a detail that the tools can't supply?**

Claude can recognize that it needs more information and ask for it. An agent is Claude working from a goal and a set of tools, and asking the user a question can be part of its plan. Claude Academy's course on Claude with Google Cloud's Vertex AI gives an example: a user asks "When does my 90-day warranty expire?" without a start date. Claude first asks when the user obtained the warranty. With that answer, it calls `add_duration_to_datetime`, a tool that adds time to a given date, to calculate the expiration date.